The value-creation-plan skill, in Anthropic's anthropics/financial-services repository, advises being realistic about timing: it states that "most PE value creation takes 12-24 months to show in financials", where PE means private equity. On quick wins, the skill says they matter for momentum and credibility, and it pairs that with a warning not to over-rotate on cost cuts at the expense of growth.